**From matter files to dated events in the `/chronology` skill**

The litigation-legal plugin in Anthropic's GitHub repository anthropics/claude-for-legal includes a `/chronology` skill that builds a timeline of a legal matter from its documents. Two of its steps turn raw material into entries: Step 2, "Pull + read", and Step 3, "Extract events".

How a document gets read depends on where it lives. PDFs, .eml emails, .docx files and .txt files are read directly. A Gmail or Outlook archive is searched by date range plus counterparty or key terms, provided that an MCP connector (an integration configured in the user's environment) is authenticated; without one, the user exports the relevant threads to a folder. The eDiscovery platforms Everlaw, Relativity, DISCO and Aurora are pulled by custodian and date range when a connector is available, and otherwise the user supplies an export. If a declared document source can't be accessed, the skill instructs Claude to name it explicitly in the output's Gaps section instead of silently proceeding.

Step 3 then looks for five kinds of dated events, each with its own pattern:

- Email: `[date] [sender] told [recipient] [subject/content]`
- Meeting: `[date] [attendees] met about [topic]`, per a calendar entry or notes
- Decision: `[date] [decision-maker] decided [what]`, per a memorializing document
- Filing or pleading: `[date] [party] filed [motion/complaint/response]`
- External event: `[date] [thing happened]`, such as a contract signed, a product launched or a regulator acting

Most documents produce one event. Occasionally a document produces none, because it is undated or establishes no event, and sometimes it produces several, as with a meeting summary that covers several decisions.